Building a BLE (Bluetooth Low Energy) device of one's own for the Claude desktop apps requires none of the code in Anthropic's claude-desktop-buddy repository. The repository's README directs such builders to the wire protocol instead: the UUIDs of the Nordic UART Service, the JSON schemas and the folder push transport. All three are written up in REFERENCE.md in anthropics/claude-desktop-buddy.